On the Claude API, Claude Platform on AWS, and every other platform apart from Amazon Bedrock, a Claude Fable 5.2 request that included the earlier `computer_20251124` tool got a 400 error as of November 9, 2026. Claude Mythos 5.2 followed the same rule, with Amazon Bedrock again the only exception. The fix that the release notes pointed developers to was moving to the computer use toolset.